Months after launch, a crossword-publishing site suddenly refuses Claude account logins, though no code has changed. Its custom verifier downloaded the signing keys once at startup and has held that copy ever since.

The keys that sign ID tokens for Sign in with Claude (a Beta Service whose behavior can change) rotate, so a stored copy can stop matching new tokens. Each token's header names its key in `kid` and its algorithm in `alg`. When none of the fetched keys matches both values, the verifier should fetch the keys again from the `jwks_uri` in the discovery document and look once more. If a match turns up, it verifies the signature with that key. If the fresh set still has no key with that `kid` and `alg`, the site rejects the ID token.